While reviewing a colleague's Claude Desktop setup, a DevOps engineer notices that the package providing file access is listed by name alone, with no number after it. She asks for a fix before others copy the file.

The package is the Filesystem Server, a local Model Context Protocol (MCP) server, and it should always be pinned to an exact version in `claude_desktop_config.json`:

```json
"args": [
  "-y",
  "@modelcontextprotocol/server-filesystem@2.4.1",
  "/Users/username/Desktop"
]
```

The `@2.4.1` suffix is the pin. The current version is shown on the package's npm page at npmjs.com/package/@modelcontextprotocol/server-filesystem, and the pin should be updated when a security fix is released. The engineer also notes one limit in her review: the pin doesn't cover the package's dependencies.